**Identifying a public or private company at the top of a banking profile**

When the subject of a deal profile is privately held, Claude is instructed to display "Private Company" prominently, leave out ticker and exchange, and give the latest known valuation. A public company gets its ticker, exchange and market cap. Either way, the block lists the company's name, headquarters location, founding year, approximate headcount, enterprise value and ownership type, chosen from Public, PE-backed (naming the private equity sponsor), Family or Other. These key-value pairs form the Company Header of the IB/M&A tear sheet in the tear-sheet skill of S&P Global's plugin.